**Q: I'm new to Claude Managed Agents on Amazon Bedrock. My agent stopped partway through a turn and the error mentions a compaction limit. What is that?**

Compaction is the summarization of a session's context, which appears in the event list as `agent.thread_context_compacted`. The beta Managed Agents API on Amazon Bedrock caps how many compactions can happen back to back while the model produces neither a message nor a tool call. Once that maximum is reached, the turn stops and you get a `session.error` event whose `error` is a `BetaManagedAgentsCompactionLimitReachedErrorObject`. It doesn't signal a failed request, so don't treat it like an overload or rate-limit error. The thread goes idle with `stop_reason: retries_exhausted` in the usual case, and your next `user.message` begins a new turn.